Sales reps for a recruiting assistant have started promising every prospect that "your company can pay for the AI part directly." The developer is asked for two qualifying questions that reps can put to a staffing agency on the first call.

The promise refers to Linked billing, a feature of Claude Platform OAuth (in beta) that lets customers pay for a product's Claude usage through their own Claude organization. Two conditions on the customer's side supply the questions. First, does the agency have a Claude organization that pays Anthropic directly? Linked billing works only for customers that do. Second, who holds the Admin or Billing role in that organization? That person has to approve the recruiting product's OAuth app, because someone with neither role can't approve it.